A backend engineer is supporting a virtual events venue built in Unreal. Presenters should enter Zoom meetings as hosts and the audience as ordinary participants, and he has been searching Zoom Marketplace for the setting that tells the two apart.

The value is not something to look up there. In the partner-built Zoom plugin (GitHub repository anthropics/knowledge-work-plugins), the Unreal Meeting SDK environment variables reference lists `ZOOM_ROLE` as a required variable whose value comes from the app's business logic. It sets the signature role and has two listed values, `0` for attendee and `1` for host.

His own application decides who is who. An audience member gets:

```
ZOOM_ROLE=0
```

A presenter acting as host gets:

```
ZOOM_ROLE=1
```

Starting a meeting as host also calls for `ZOOM_ZAK`, the host authorization token.